A business development associate opens Claude Cowork for the first time and can't decide which ready-made package suits her, since her job mixes sales and marketing. She would prefer to describe her work and get a recommendation.

Cowork has a skill for this. In a new Cowork conversation she types:

```
/setup-cowork
```

The skill starts a short interview in which Claude asks about the type of work she does. Claude then suggests the plugin, a packaged set of skills built around a job, that would work best for her needs. She can add the suggested plugin right from the chat and test it in that same conversation. Once it is installed, she can customize it for her team.